Monday's digest email at a ski resort should cover Claude course records that changed during the previous week and nothing else. The first draft passes bare dates like `2026-10-01` and leaves the sort order at its default.

Time filters on the Admin API's Claude Academy enrollments endpoint have two requirements: `order_by=updated_at`, and a time that includes a time zone. Use `updated_at[gte]` or `updated_at[gt]` for the time to read from, and `updated_at[lte]` or `updated_at[lt]` for the time to read to:

```
GET /v1/organizations/academy/enrollments?order_by=updated_at&updated_at[gte]=2026-10-05T00:00:00Z&updated_at[lt]=2026-10-12T00:00:00Z
```

The lower bound is loose: `gte` and `gt` can also return enrollments that last changed slightly before the given time. To keep last week's items from repeating, the digest should compare each enrollment's `updated_at` with the start time itself, or skip an `id` whose change it already reported.